**Confirming that a Claude Code plugin loads and has not regressed**

Two questions matter before a Claude Code plugin is released: does it load after installation, and did a change break something? For the first, list the plugin in a marketplace on your own machine, meaning a JSON catalog of plugins. Register it with `claude plugin marketplace add ./path-to-marketplace`, install the plugin from there, and open a session to check. The second question applies when the plugin has an eval suite, and the shell command that answers it is:

```bash
claude plugin eval
```